**Why a stored `btgt_` or `capp_` ID stops resolving**

A channel that is no longer set up in Claude Tag takes its Bundle target out of reach, and the same goes for a workspace. A detached target, or one requested under a Bundle that doesn't own it, is also unreachable. Bundles themselves can't be found if they don't exist or if a different organization owns them, and in a well-formed request this result takes precedence over any other errors present. The Claude Tag API, a beta limited to Claude Enterprise organizations, reports each of these valid but unmatched IDs with `404`.